**My plan: pick a tight task budget, then replicate the countdown in my own code so I stay in control. Sound reasonable?**

The recommended approach is the opposite on both points. For task budgets, the Claude API beta enabled by `task-budgets-2026-03-13`, set a generous `total` and let the model regulate itself against the countdown that the server injects. A client-side copy is hard to keep accurate, since the countdown reflects tokens processed in the current agentic loop and leaves out tokens resent between requests. Feeding the copy back can do damage too: decrementing `remaining` while resending full history under-reports the budget, and `claude-opus-5-6` then finishes earlier than the budget allows. A simple object is enough:

```json
{ "type": "tokens", "total": 64000 }
```